**Q: After reading my Claude monthly recap I want to set some downtime. Where are the controls for quiet hours and breaks?**

Go to **Settings > Wellbeing** to set quiet hours and breaks in Claude. If you have the older Settings layout, click "Set quiet hours and breaks" below the daily activity chart in the recap's "Your time with Claude" area.

Some versions of the recap also carry a shortcut called "Decide when Claude is off," which leads to your quiet hours and break reminders. You will find it on iOS and Android, and in the older Settings layout on the web. The monthly recap itself appears on Free, Pro, Max, and Ultra plans when memory is turned on, and isn't available on Team or Enterprise plans.